**Q: So I figured `pushMessages()` in PHP simply stacks my message on top of whatever the loop records anyway. Claude's tool turn seems to be missing from the history, though. Why?**

Inside the loop, `pushMessages()` replaces the automatic step instead of adding to it. The Claude API's PHP SDK tool runner (beta) has two methods that modify its state, `setMessagesParams()` and `pushMessages()`, plus `getParams()` for reading it. Calling either setter from the loop body tells the runner to skip its automatic append of the assistant message and tool results, and the conversation continues from your modified state.

If that turn should count, add the assistant message and a tool result yourself along with your new message. Make such changes conditionally, so that the loop can exit when Claude makes no tool calls.